Clean black-and-white printing is the reason Word documents from the `k12-lesson-plan-creation` skill (repository anthropics/k12-teacher-skills) keep color to a minimum. Individual sections and lesson phases are not given their own colors on this path. Styling instead reaches all the documents through three fields, `primary`, `title_size` and `body_size`, which make up the `theme` in the skill's `lesson.json` content file.